**What `roles/claude.user` covers for a Managed Agents worker**

`roles/claude.user` contains every permission that a self-hosted worker for Claude Managed Agents (beta) needs on Claude Models on Google Cloud (Anthropic managed). Grant it to the worker's Google Cloud identity on the project. The worker is the process you write to claim sessions and run the agent's tool calls locally, and its credentials must be kept where those tool calls cannot reach them.